Jentic supports comparing API options from inside Claude. Under "Compare your options," its Claude marketplace listing gives the example prompt "Compare geocoding APIs on rate limits, auth, and free tier." In that example the category is geocoding, and the comparison runs along three criteria: rate limits, authentication, and the free tier each API offers.